A security analyst at a coworking company is reviewing the endpoint that receives Zoom notifications. She asks the developers what the endpoint does when an incoming request fails its authenticity check, and who hears about it.

The Zoom plugin's reference "Distributed Meeting Creation and Event Processing with Fallbacks", in the GitHub repository anthropics/knowledge-work-plugins, covers this as a webhook verification failure in its fallback matrix, a table that pairs each failure with a primary response and a fallback. The primary response is to reject the request with `401`. The fallback is to alert the security pipeline. In the reference topology, signature verification and URL validation come before the queue. The reference also notes that signature verification in Express requires the raw body:

```ts
app.use(express.json({
  verify: (req: any, _res, buf) => {
    req.rawBody = buf.toString('utf8');
  },
}));
```